Emergent, the company that builds autonomous coding agents with Claude, has "had three lives," in the words of CEO and co-founder Mukund Jha. Its first product was an AI-powered QA (quality assurance) testing tool, with agents that could navigate web applications, understand interfaces and verify functionality. On day one of Y Combinator, the team realized that an AI able to understand applications well enough to test them could also build them, and the company pivoted immediately.